**Spotting restart-stopped tasks and timed-out hook callbacks**

When a worker process restarts and that stops a background task, a TypeScript Claude Agent SDK host can see the cause in the task's `task_notification` message, which has carried this value since version 0.3.273:

```ts
reason: "worker_restart"
```

A timed-out hook became visible in that release as well. If the host's callback for the `SessionStart` or `Stop` hook times out, a single line is written to the transcript, and it is not repeated until the host has answered again.